CreateMemory adds a text document, called a memory, at a given `path` in a Claude Managed Agents (beta) memory store. The SDK method is `memories.create`, and the endpoint is:

```
POST /v1/memory_stores/{memory_store_id}/memories
```

If a memory already occupies that path, the request returns `409` with the error `memory_path_conflict_error`. The error includes `conflicting_memory_id`, which identifies the memory that holds the path.